**Who runs a memory tool call**

When Claude asks to use the memory tool (persistent notes stored outside the context window), the request arrives as an ordinary `tool_use` block, and the application's own code carries it out. The Python research agent in the Claude Cookbook's context engineering notebook checks the name of each call. Calls such as `read_file` go to `execute_research_tool`, and both paths end in a `tool_result` block tied to the call's ID. Calls named `memory` are routed to the handler object given to the loop, through `memory_handler.handle`.

```python
if call["name"] == "memory" and memory_handler is not None:
    result = memory_handler.handle(call["input"])
```